**`MobileRTC` and `sdkAuth` in the iOS bridge of the Zoom Meeting SDK React Native wrapper**

`MobileRTC` is what the iOS bridge of the Zoom Meeting SDK React Native wrapper initializes, together with the auth service. The iOS bridge is the wrapper's native side for iOS, and its authentication call is `sdkAuth`, made with a JWT. These details are stated in the native bridge notes of the Zoom plugin, a partner-built Claude plugin that is part of the anthropics/knowledge-work-plugins GitHub repository.